**Several candidate fixes and an eval to judge them**

Given a handful of possible repairs for a harness that loses `thinking` blocks on Claude Fable 5.1 or Claude Haiku 5.5, apply them in separate rounds. After each, read the drop count and decide whether the change stays or is reverted. The losses come from preserved thinking, the Claude API's rule that earlier conversation content must match a block's `signature`. Once the project has an eval, the loop to use for these rounds is the `hillclimb` subcommand of `/claude-api`.